**Claude Platform on AWS supports the Cyber Verification Program with EFS, so Bedrock is the same deal, right? It's all AWS.**

No, the two are treated differently. Claude Platform on AWS is one of the platforms where the Cyber Verification Program works with Enterprise Frontier Safeguards (EFS), the beta offering that keeps stored prompts and responses in your own cloud account. Amazon Bedrock isn't on that list. EFS on Amazon Bedrock doesn't make the program available by itself. To use the program on Bedrock, your organization needs a data retention exemption that covers it, meaning Anthropic's authorization to use Claude Fable or Claude Mythos models under Legacy ZDR. Your Anthropic account team can say whether an exemption you hold covers the program, and can discuss options if you lack one.